For a year, a museum's audio-guide backend has sorted Claude's replies by why they ended, with a catch-all branch that passes anything unlisted along as finished. The team now wants exhibit details returned in a fixed schema and turns on structured outputs.

That change opens a gap. On models later than Claude 5.5, the Claude Messages API can set `stop_reason` to `schema_enforcement_failed` in the rare event that output doesn't match the schema. A catch-all branch would accept that reply as complete. Any application using structured outputs or strict tools needs an explicit case for it, one that discards the response and runs none of its tool calls. In Python:

```python
def handle_response(response):
    match response.stop_reason:
        case "schema_enforcement_failed":
            return None  # discard, run no tools
        # cases for tool_use, max_tokens, pause_turn and others go here
        case _:
            return next(
                (block.text for block in response.content if block.type == "text"),
                "",
            )
```